**Q: I'm nervous about letting an AI touch my ad accounts. If I use Windsor.ai with Claude, I get to approve edits first, right?**

Yes, according to the Windsor.ai plugin listing in the Claude marketplace. It states two safeguards. First, Claude asks the user to confirm each change before that change runs. Second, new campaigns, ad sets and ads are created paused. A user who asks Claude to build a Meta Ads campaign through Windsor.ai, for example, is asked to confirm, and the resulting campaign starts in a paused state. Pausing and enabling are among the changes the listing says the plugin can make in Meta Ads and Google Ads.